A DevOps engineer moved a working agent script from her laptop to a fresh checkout on a build server. It now dies immediately with an "ENOENT" error on spawn, before Claude does anything. The script points the agent at a folder named `agent`, which nobody created on the server.

In the TypeScript Claude Agent SDK, the `cwd` option of `query()` sets the working directory in which the agent runs, and that directory must already exist. The SDK spawns a Claude Code process as a subprocess, and the fix for "ENOENT" errors at that step is to make sure the `cwd` directory is there. She adds one command ahead of the run:

```bash
mkdir -p agent
```

The option itself stays as it was:

```typescript
const q = query({
  prompt: 'Your prompt here',
  options: { cwd: 'agent' }
});
```